**Who decides what Claude's structured response looks like?**

*Does Claude pick the field names, or do I? And if it's me, must I write raw JSON Schema by hand in Python?*

You decide. With structured outputs on Claude Platform, the shape of the response comes from a JSON schema that you send together with the request, and Claude's response follows it. In the Anthropic Python SDK you can skip hand-writing the schema, because a Pydantic `BaseModel` class can serve as one:

```python
from pydantic import BaseModel


class LineItem(BaseModel):
    description: str
    quantity: float
    unit_price: float
```

This class declares three fields, one string and two floats. A class like it is passed as `output_format` when you call `client.messages.parse()`.